**Filling in the `<repo-id>` and `<owner-id>` placeholders**

A template for an Anthropic workload identity federation rule for GitHub Actions leaves two blanks, one for the repository and one for its owner. Replace only the placeholder text and keep the surrounding quotation marks, since the Claude Admin API treats every match claim value as a string. The real values are one command away: `gh api repos/OWNER/REPO --jq '.id, .owner.id'` returns the repository ID and then the owner ID. They go under `repository_id` and `repository_owner_id` in the `claims` passed to `client.beta.organization.federation.rules.create()` in Python, which accepts an `org:admin` OAuth token and rejects API keys.